**We run an A/B test across Claude Sonnet 5, 5.5 and 5.6 with one request template that disables thinking. Can the template stay identical?**

It can't, because each of the three treats `thinking: {"type": "disabled"}` as a different case.

Claude Sonnet 5 (`claude-sonnet-5`) thinks adaptively by default, meaning Claude chooses when and how much to think, and it accepts `disabled`. Claude Sonnet 5.5 (`claude-sonnet-5-5`) has the same default, but `disabled` returns a 400 error there. Its option is `thinking: {"type": "between_tools"}` at `high` effort or below, which turns off the up-front thinking that comes ahead of the response. Claude Sonnet 5.6 (`claude-sonnet-5-6`) always uses adaptive thinking, and no request can turn it off.

Set the `thinking` field per model ID in your Claude API client.